**What is the Learn with Coursera plugin, and do I need anything else to use it?**

Learn with Coursera is a plugin listed in the Claude plugin marketplace on claude.com. It acts as an AI learning advisor: you bring a learning goal, and it turns that goal into a personalized Coursera experience by asking a few questions, searching Coursera's catalog and delivering a matching resource. There is one prerequisite. The Coursera connector has to be enabled, because the plugin requires it for catalog search and content delivery. So plan on two things, installing the plugin and enabling the connector.